Dmitri is trying out a third-party tool server and several shell scripts with Claude Code. His terminal holds keys for Anthropic and for his cloud provider, and he doesn't want those keys handed down to every program that Claude Code launches.

Claude Code 2.1.83 added an environment variable for this:

```bash
CLAUDE_CODE_SUBPROCESS_ENV_SCRUB=1
```

When it is set, Claude Code strips Anthropic and cloud provider credentials from the environments of its subprocesses, the child programs it starts. Three kinds are covered: the Bash tool, hooks, and MCP stdio servers, meaning MCP servers that communicate over standard input and output. Dmitri's tool server, if it is an MCP stdio server, falls in the third group, and the scripts run through the Bash tool or as hooks fall in the first two.